When a Cowork session VM (virtual machine) or a Claude Code environment runs out of disk space, or is at risk of doing so, the Claude marketplace has a plugin aimed at that problem. According to its listing, the plugin covers both prevention of disk-full errors and recovery from them. It is called Vm Disk Cleanup, and its marketplace page is claude.com/marketplace/plugins/vm-disk-cleanup.